The Claude for Legal Individual Contributor License Agreement v2.2 contains a warranty disclaimer in section 6 (Support and Warranties). Under it, contributors provide their Contributions, meaning original works of authorship they intentionally submit to Anthropic, PBC, on an "AS IS" basis, without warranties or conditions of any kind, either express or implied. Two exceptions apply: where applicable law requires otherwise, and where something different is agreed to in writing. The disclaimer names warranties or conditions of title, non-infringement, merchantability, or fitness for a particular purpose, and it lists them "without limitation."